When a Claude Opus 5.6 response uses up the space left in the context window, generation stops and the response reports why. An application on the Messages API needs a branch for this case, since Claude Opus 5.6 accepts a request as long as its input fits. The stop reason to match is `model_context_window_exceeded`, tested here in Python on the `response` object returned by `client.messages.create`:

```python
if response.stop_reason == "model_context_window_exceeded":
    pass
```